The Governance Working Group of the Model Context Protocol (MCP) project acts as a voice channel from the community to the Core Maintainers. Contributors and observers raise concerns in the `#governance-wg` channel or at the group's monthly working session. The group's Lead takes the concerns that need Core Maintainer attention to the monthly Core Maintainer plus WG/IG leads meeting, where WG and IG stand for Working Group and Interest Group. This role is advisory and non-binding.